Readers who want to see how Claude can summarize material and synthesize information drawn from more than one source have a dedicated guide in the Claude Cookbooks. That guide applies various techniques to the task. It is titled "Summarization with Claude" and lives in the anthropics/claude-cookbooks repository on GitHub, under the path `capabilities/summarization`.